The plugin-dev toolkit, Anthropic's Plugin Development Toolkit in the `claude-plugins-official` GitHub repository, provides seven specialized skills for building Claude Code plugins. In the order its README lists them, they are hook-development, mcp-integration, plugin-structure, plugin-settings, command-development, agent-development and skill-development. Each name points to the part of plugin work that the skill handles, such as hooks, Model Context Protocol servers or slash commands.